**Q: I'm new to Claude Code. When I've got an error log or a design mockup, I've been summarizing it in my own words. Is there a better way to get it in front of Claude?**

Yes: if you already have the thing Claude needs, hand it over instead of describing it. Claude Code gives you a route for each kind of material.

For a file, type `@` followed by the path, and the file's contents are included in your message. For an image, such as a screenshot of the design or of the error, paste it into the prompt. For command output, pipe it in from your shell:

```bash
cat error.log | claude -p "what's going on here"
```

That command sends the contents of `error.log` to Claude along with your question.